**What a new Asana task needs**

A new Asana task needs one anchoring field under `data`: its `parent`, its `projects` or its `workspace`. Everything else is a choice among `name`, `notes`/`html_notes`, `assignee`, `due_on`/`due_at`, `start_on`, `followers` and `custom_fields`. A body anchored on a parent task, with a name added, has this form:

```
{"data": {"parent": "TASK_GID", "name": "..."}}
```

Per the asana-api skill in Anthropic's claude-tag-plugins repository, the endpoint that accepts such a body and creates the task is `POST /tasks`.